An engineer on a travel-booking assistant wants Claude to retain each traveler's seat and hotel preferences from one chat to the next. He finds the Python class `BetaAbstractMemoryTool` and the method `client.beta.messages.tool_runner`, sees "beta" in both, and begins hunting for a header to add to his requests.

No such header is needed for the feature he wants, the memory tool. Its status is stable, and it doesn't require a beta header. The word appears because the SDK memory helpers and the tool runner live in the SDK's beta namespace. The tool also works through the regular Python call `client.messages.create`, given this argument:

```python
tools=[{"type": "memory_20250818", "name": "memory"}]
```

He can use that call and run the tool-use loop himself, or use the beta-namespace helpers that handle the loop for him.